`file_get_contents('php://input')` and `getallheaders()` are, in that order, the arguments of `$client->beta->webhooks->unwrap()` in a PHP handler for Claude Managed Agents webhooks. The first expression yields the raw request body and the second yields the request headers. This beta method of the Claude PHP SDK checks the signature against `ANTHROPIC_WEBHOOK_SIGNING_KEY`. It then returns the typed event, or throws `Anthropic\Core\Exceptions\WebhookException`.

```php
$event = $client->beta->webhooks->unwrap(
    file_get_contents('php://input'),
    getallheaders(),
);
```